**Reading every service account member across pages**

Collecting all service account members of a workspace may take several requests to `GET /v1/organizations/workspaces/{workspace_id}/service_accounts`, the beta Claude API endpoint List Service Account Workspace Members. Each response carries either an opaque cursor or null in `next_page`. A null value marks the end of the results. A cursor value is sent unchanged on the next request, in the optional query parameter called `page`.